**Does changing the agent affect sessions that are already open?**

*I disabled dynamic workflows on my agent an hour ago and expected a long-running session to pick that up. Is there a propagation delay?*

Waiting won't help, because no delay is involved. A Claude Managed Agents (beta) session copies the agent's dynamic workflows setting, which governs whether the agent can start workflow runs, at the moment the session is created. Changing the agent afterward with `agents.update()` doesn't alter existing sessions.

This works in both directions. A session created while workflows were enabled keeps them enabled, and one created while they were disabled doesn't gain them when you enable the feature later. To work under the new setting, create a new session after updating the agent.